Two versions of one coding product, one that chats with the developer throughout and one that takes a single request and works alone, may show different token totals. The conversational version tends to be the heavier one. The main driver is added reasoning that follows user turns, a behavior of Claude Opus 4.8 that separates interactive, synchronous coding agents from autonomous, asynchronous ones.